**If I rename a plugin in my marketplace, do its skills and commands get renamed too?**

*I'm new to running a Claude Code marketplace. I listed someone's plugin as `ship-it`, though their `plugin.json` has `"name": "deploy-tools"`. Will the stuff inside it now be grouped under `ship-it`?*

It won't. A plugin's components, such as its skills, commands and agents, are namespaced under the `name` in the plugin's own manifest, `.claude-plugin/plugin.json`. When your marketplace entry picks a different `name`, the namespace stays `deploy-tools`.

Your `ship-it` name is used elsewhere: it's the one that the `enabledPlugins` setting goes by. This split between the two names is fixed, and the entry's `strict` field, which decides whether the entry may add components to the plugin, can't change it in either direction.